**Q: How do I see which account Claude Code in VS Code is using, and change it or log out? Any downside to logging out?**

Type `/` in the prompt box at the bottom of the Claude Code extension's chat panel and pick an entry:

- **Status** shows which account you're signed in to.
- **Switch account** opens the sign-in screen so you can sign in with another account.
- **Sign out** signs you out of your Anthropic account.

Signing out does cost you something: you also lose saved MCP server logins (for the external tools you've connected) and plugin secrets. With a third-party provider (Amazon Bedrock, Google Cloud's Agent Platform, or Microsoft Foundry), **Sign out** isn't shown, and in most cases **Switch account** isn't either.